Every type, interface and union member for Roots, Sampling and Logging stays in the Model Context Protocol (MCP) draft schema when those features become deprecated. A developer who looks up `Root`, `CreateMessageRequest` or `LoggingLevel` still finds the definition, now with a JSDoc `@deprecated` annotation attached. The file that receives these annotations is `schema/draft/schema.ts`, and the proposal that calls for them is SEP-2577 (created 2026-04-14, status Final).